**Q: We want different teams to get different MCP servers in the Claude Office add-in. I think that means standing up a bootstrap endpoint rather than writing user attributes. Right?**

Right. The `claude-for-msft-365-install` plugin offers two mechanisms for per-user config, and the choice depends on what you're carrying.

Extension attributes are written with an `az rest PATCH` per user. They're less work, but they're always flat strings of at most 256 characters, and on Anthropic's Entra app they're limited to eight connection keys such as a token, region or role.

A bootstrap endpoint is an HTTPS service you build. It takes more work and has no shape limits. It carries `mcp_servers`, `skills`, any other provider, telemetry or policy key, and anything structured.